**Do concurrent sessions need separate machines to share a store?**

*I heard that a memory store can be mounted by only one session per host. Do I really need a server for each parallel session?*

The limit is per filesystem, not per host. Two self-hosted Claude Managed Agents (beta) sessions can't mount the same memory store on one filesystem at the same time, because both need the identical path under `/mnt/memory/`. Give each session its own filesystem and they can run side by side. The sandbox-per-session pattern does this automatically, as every sandbox comes with a filesystem of its own, and one host can run many such sandboxes. In that pattern, the sandbox image needs a writable `/mnt/memory`.